Reading a million cached tokens on Claude Mythos 5.2 costs twenty cents, against $8 for a million tokens of regular input. Putting tokens into the cache is the pricier step, and its rate depends on duration: $10 per million tokens for the 5-minute option, or $16 per million for the 1-hour option. These write and read charges make up the prompt caching prices for Claude Mythos 5.2, the model Anthropic offers to verified organizations.